# Glossary of agent setup terms (Claude Managed Agents, PHP SDK)

These entries apply to PHP SDK 1.0.0 or later, where Claude Managed Agents calls sit under `$client->beta`. Earlier SDK versions require a `type:` argument on most `::with()` calls.

**Agent toolset.** An entry in an agent's `tools` list, built with `BetaManagedAgentsAgentToolset20260401Params::with(...)`. It accepts a `defaultConfig` for default settings and a `configs` list for individual tools.

**`Anthropic\Beta\Agents`.** The namespace that holds the toolset classes. A file that builds a toolset imports from it:

```php
use Anthropic\Beta\Agents\BetaManagedAgentsAgentToolset20260401Params;
use Anthropic\Beta\Agents\BetaManagedAgentsAutoPolicy;
```

**`auto` permission policy.** A policy under which a tool call can pause for approval. PHP code constructs it as `BetaManagedAgentsAutoPolicy::with()`, with empty parentheses. Selecting it commits the application to writing approval handling, since a paused call waits until the loop that streams the session's events replies. With nobody watching, the reply is `deny`, and replying `allow` to every paused call is never acceptable.

**Web tool configs.** `web_fetch` and `web_search` have one class each: `BetaManagedAgentsWebFetchToolConfigParams` for the first and `BetaManagedAgentsWebSearchToolConfigParams` for the second. One does not control the other, so an agent with both switched off carries two entries:

```php
configs: [
    BetaManagedAgentsWebFetchToolConfigParams::with(enabled: false),
    BetaManagedAgentsWebSearchToolConfigParams::with(enabled: false),
],
```

**Agent reference.** The value given to `agent:` in `$client->beta->sessions->create()` to say which existing agent the session runs. As an associative array it has three keys, and the last two take values that came back from creating the agent:

```php
agent: ['type' => 'agent', 'id' => $agent->id, 'version' => $agent->version],
```

The same argument also accepts `$agent->id` alone or the typed `BetaManagedAgentsAgentParams::with(id: $agent->id, version: $agent->version)`.